**Filtering events on `session.status_idled` isn't the right filter?**

*I copied the webhook name into my Claude Managed Agents event filter to learn why a session paused. A teammate says that's wrong. Why?*

Your teammate is right: `session.status_idled` names the webhook, while the event is `session.status_idle`, with no final "d". The webhook fires for any idle reason, so the event is where you learn the cause. In Claude Managed Agents (beta), list the session's events with these values:

```
types = session.status_idle
order = desc
limit = 1
```

That returns the most recent idle event. If its `stop_reason.type` is `requires_action`, the session is waiting on you, and `stop_reason.event_ids` lists the events it is waiting on.